A data engineer named Wen wants Claude to run a script that fetches table schemas from her team's metadata service. Her first idea was to bake a shared password into the machine image so the script could log in.

Her sessions run in a Claude Code self-hosted environment (public beta on Team and Enterprise plans), so each one already holds an Anthropic-signed JWT in `CLAUDE_CODE_SESSION_ACCESS_TOKEN`. The session presents it like any bearer credential. A script that Claude runs calls her service using:

```bash
curl -H "Authorization: Bearer $CLAUDE_CODE_SESSION_ACCESS_TOKEN"
```

followed by the service's URL. On the receiving side, the metadata service fetches the verification keys that Anthropic publishes at a public JWKS (JSON Web Key Set) endpoint, verifies the signature, and reads the claims to decide what access to grant. If the session sits behind a self-hosted Agent Proxy, its default token can't be verified this way.